How far can a Claude API workload be cheapened before quality gives way? Finding out takes small moves, each checked against the eval. Effort goes down first on the model already in use, and a move to the next tier is earned only when `low` passes. The new tier begins at its own default effort, which differs by model along with the supported range, so no fixed level should be carried over. Tiers lacking `effort` support get one evaluation at their default. The process ends when no cheaper tier remains. This is the stepping-down method.